**Where does the QuickDesign skill make Claude stop and ask me before it spends credits?**

There are two mandatory stops, defined in the skill's `confirmation-rules.md` file in the anthropics/claude-plugins-community repository. QuickDesign generates AI images and videos for credits, and the skill calls its pause points confirmation gates. Gate 1 is a plan summary that Claude presents before any generation. Gate 2 applies when a "banana edit" (an image edit made with Nano Banana) will feed into Seedance reference-to-video, or R2V: Claude must get your approval of the edited image before Seedance runs. Both gates are mandatory in any paid generation pipeline, subject to a few narrow exceptions, and the skill says that skipping either one "burns user credit and trust."